**Session stores in the Claude Agent SDK**

An agent built with the Claude Agent SDK keeps a transcript of each session. Unless you configure something else, the SDK writes those transcripts as JSONL files under `~/.claude/projects/` on the local filesystem, where only that machine can read them. A `SessionStore` is an adapter that mirrors the transcripts to a backend you supply, which can be an object store, a key-value store, or a database. With the mirror in place, a session that began on one host can be resumed on a different host, provided the second host runs from a matching working directory.

Three needs commonly lead to a store. In multi-host deployments, serverless functions, autoscaled workers, and CI runners have no common filesystem, and a shared store lets replicas pick up each other's sessions. For durability, an external store outlasts the restarts and redeploys that wipe ephemeral containers. For compliance and audit, transcripts remain in storage you already govern, under your own retention rules, encryption, and access controls.

The interface has two required methods. The SDK calls `append` while a query runs, handing it batches of transcript entries; each entry is a JSON-safe object that corresponds to one line of the local JSONL. It calls `load` to read entries back: before the subprocess spawns when `resume` is set or `continue: true` resolves the newest store session, and once per session when listing falls back from `listSessionSummaries`. For an unknown session, `load` returns `null` (`None` in Python).

Four more methods are optional: `listSessions`, `listSessionSummaries`, `delete`, and `listSubkeys`. Python names them `list_sessions`, `list_session_summaries`, `delete`, and `list_subkeys`, and lets you omit them or raise `NotImplementedError`. The types `SessionStore`, `SessionKey`, `SessionStoreEntry`, and `SessionSummaryEntry` come from `@anthropic-ai/claude-agent-sdk` in TypeScript and `claude_agent_sdk` in Python.